**Who can read the orchestrator's health and metrics endpoints**

No credentials are needed to read `/healthz` or `/metrics` from the orchestrator of a Claude Code self-hosted environment, a public beta feature of Team and Enterprise plans, and by default they are exposed on all network interfaces. An operator who wants them off the network can bind them to the loopback address. Another container in the same pod, or any other process sharing that loopback interface, keeps its access even then. The flag that makes this change at orchestrator start is `--health-host 127.0.0.1`.